**Avoiding generic AI aesthetics in generated interfaces**

Frontend interfaces that are distinctive, production-grade and free of generic AI aesthetics are the stated output of a plugin that Anthropic builds and maintains itself. To find it, open the anthropics/claude-plugins-official repository on GitHub and look in `/plugins`, which holds Anthropic's internal plugins. The folder there called `frontend-design` contains the Frontend Design plugin, and the description of what it generates comes from the README inside that folder.